**The `PeekMessage` loop in the Zoom plugin's Windows skill**

The `PeekMessage` loop given by the partner-built Zoom plugin's Windows Meeting SDK skill has two levels. An outer `while (!g_exit)` keeps the program alive. An inner loop drains pending Windows messages with `PM_REMOVE`: on `WM_QUIT` it sets `g_exit = true` and breaks, and for any other message it calls `TranslateMessage(&msg)` and `DispatchMessage(&msg)`. Each outer pass ends with a 100-millisecond `std::this_thread::sleep_for` to avoid busy-waiting.

```cpp
MSG msg;
while (!g_exit) {
    while (PeekMessage(&msg, NULL, 0, 0, PM_REMOVE)) {
        if (msg.message == WM_QUIT) {
            g_exit = true;
            break;
        }
        TranslateMessage(&msg);
        DispatchMessage(&msg);
    }
    std::this_thread::sleep_for(std::chrono::milliseconds(100));
}
```